# Planning notes: moving from case listing to message reading

A team on Claude Platform already polls the beta Safety Cases API with a Console Admin API key to discover Safety Cases, which are cases that Anthropic sends with a list of flagged messages. The next stage reads those messages, and it needs its own credential plan.

**Credential.** The reader uses an access token with the `flagged_messages:read` scope. Obtaining one requires the admin role in the Claude Console organization.

**Reach.** Requesting the token for a single workspace does not narrow it. It covers all workspaces in its organization, so one token serves the whole reader.

**Source of the token.** The place where the read runs decides the method.

| Where the read runs | How the token is obtained |
| --- | --- |
| A person's own computer | `ant auth login --profile flagged-messages --scope flagged_messages:read`, which activates that profile for every client on the computer |
| A workload | A Workload Identity Federation rule, created in the Claude Console with that scope and matched to one exact workload identity; the rule's service account needs the admin role |

The team's reader is a server job, so it takes the second row.

**Environment.** The SDK finds the token through the federation settings. `ANTHROPIC_API_KEY`, `ANTHROPIC_AUTH_TOKEN`, and similar variables override it, so the job's environment leaves all of them unset.

**Timing.** The reader fetches and saves every listed message as soon as the poller sees a new case. A message expires at `content_expires_at`, no later than 28 days after its own `created_at`. It can become unreadable earlier, and an open case does not postpone expiry.